Anthropic's `procedure-coding` skill, from the anthropics/healthcare repository, lists hospital observation hours among the HCPCS Level II items Claude should check for. When the note shows the patient was placed in observation status or remained in it, Claude codes the per-hour observation service. If the patient was placed in observation without a preceding emergency department (ED) visit, Claude also adds the direct-referral code.